Loading every tool definition into a Claude API request has a measurable price even with prompt caching on. Anthropic tested this on August 19, 2026, with Claude Sonnet 5 triaging 20 issues. The agent kept its own two tools and gained real definitions from public MCP servers. With all definitions loaded, the mean run cost at list prices was $0.55 at 7 total tools and $1.02 at 502, nearly double. Every tool call went to one of the agent's own two tools, so the increase reflects definitions that were carried and never used.